**The schema is identical, so why a schema finding?**

A developer compares two requests to Claude Fable 5.1, sees every `input_schema` match, and wonders why earlier `thinking` blocks were invalidated with a pattern that mentions schemas. The tool descriptions are the next place to look. On the Claude API, the prefix check for preserved thinking treats a reworded description as a change to the tool's definition and labels it just as it labels a schema edit. Either one is reported as `prefix_binding_mismatch` with `pattern=tool_schema_changed`.